**Exercise: match each office-move task to an Enterprise Admin API scope**

A company on Claude Enterprise is moving offices and reshuffling staff. Name the scope that an Enterprise Admin API key needs for each task.

1. Fetch the current IP allowlist, then replace it with one that has the new office's addresses.
2. Show the allowlist on a status page.
3. Find invites that were sent earlier, and check what each role permits.
4. Withdraw an invite, change one member's role, and remove another member.
5. Check which spend limit applies to a transferred member.
6. Clear that member's per-user spend limit and deny an outdated increase request.

**Answers**

1. `write:ip_allowlist` alone, because it both reads and replaces the allowlist. The IP allowlist endpoints are in beta.
2. `read:ip_allowlist`, which reads the allowlist and cannot alter it.
3. `read:members`. It lists and looks up members and invites, and reads roles and their permissions.
4. `write:members`. Beyond these three actions, it creates invites and signs members out everywhere, which is in beta.
5. `read:spend_limits`, from the Spend Limits API. The same scope reads members' increase requests.
6. `write:spend_limits`, which sets or clears per-user limits and approves or denies increase requests.

Task 1 is the exception among these. A script that performs task 4 or task 6 and must first look up its target also needs the matching read scope, since `write:members` and `write:spend_limits` don't cover read endpoints.